# Worked example: two OAuth edits on an MCP tunnel connector

A team runs an MCP server behind an MCP tunnel in Claude Enterprise. Its connector uses a Tunnel OAuth configuration, in which an Owner sets the issuer and the endpoints that Claude uses for sign-in. On the same afternoon, the team makes two edits.

**Edit 1: a new token endpoint.** The **Authorization endpoint** is `https://login.example.com/authorize`. The Owner enters `https://tokens.example.com/token` in **Token endpoint**, and claude.ai rejects it. The field takes only two kinds of URL: one under `tunnel.anthropic.com`, or one on the same origin as **Authorization endpoint**. The host `tokens.example.com` is neither. The Owner routes the authorization server through the tunnel and enters a URL with that route's tunnel hostname, which the field accepts. Claude's saved copy of OAuth metadata has no bearing on this value, because that copy doesn't affect the issuer and endpoints in a Tunnel OAuth configuration.

**Edit 2: a corrected `resource` value.** An engineer fixes `resource` in the published OAuth metadata, and nothing changes. The team can't clear the saved copy, so the correction takes effect only when Claude reads the metadata again at a sign-in.

The wait depends on two reads. With a Tunnel OAuth configuration or split metadata, Claude stores the MCP server's metadata and the authorization server's metadata as a pair:

| Result of the reads | What Claude does |
| --- | --- |
| Both succeed | It reads both documents again at sign-in once the saved copy is more than 5 minutes old. |
| One or both fail | It can go on using the saved copy for up to 24 hours. |

In this case the read of the authorization server's document had failed. The `resource` correction could therefore be held back for as long as 24 hours, whichever of the two documents contained it.